**When `/login` in Claude Code ends on the identity provider's error page**

Developers signed in to their organization can lose the ability to send prompts after updating to Claude Code 2.1.345 or later, with `/login` stopping at an error page from the identity provider. This affects organizations that use in-app Workforce Identity sign-in in the Enterprise Admin Console with a sign-in flow other than `broker`. The cause is that nobody has yet registered the redirect URI for the terminal, the one ending in `/gateway-sign-in/callback`, which should be in place before developers reach that version.